Lucía built a small dashboard that counts changed settings in her university's desktop AI rollout. The very first entry shows a long list of changes, far more than any later entry, and she suspects a bug in her code.

The long list is expected. Her data comes from `claude_desktop_deployment_configuration_updated` activities in the Compliance API feed, GET `/v1/compliance/activities`. On the first version of an organization's Claude Desktop deployment configuration, `identity_settings_changed` and `local_execution_settings_changed` list every such setting that the configuration states. The first field covers non-URL settings deciding whose provider, project, account, tenant or client is used. The second covers settings such as those naming something on members' machines or deciding what may run there. Lucía can spot the first version through the activity's `version` number, which starts at 1, and treat that entry as a baseline. Both arrays give setting paths without values.